**Telling connected tools from the rest**

An integrations developer connects her agent to several MCP (Model Context Protocol) servers. She keeps a hand-maintained list of tool names so that her callbacks can tell which calls involve those servers, and the list keeps going stale.

In the TypeScript Agent SDK, those callbacks are hooks, and their input already carries the answer. The optional `mcp_server` field, of type `McpServerProvenance`, is present when the tool comes from an MCP server. Five hook inputs carry it: `PreToolUse`, `PostToolUse`, `PostToolUseFailure`, `PermissionRequest` and `PermissionDenied`.

```typescript
function note(input: PreToolUseHookInput) {
  if (input.mcp_server) {
    console.log("MCP tool:", input.tool_name, input.mcp_server);
  }
}
```

The field requires Agent SDK v0.3.274 or later, so she confirms her installed version before deleting the list. On an older release, a missing field says nothing about where the tool came from.